A startup founder wants to clear her list of open policy problems before a board meeting. To her, marking an item as done looks like housekeeping, and she asks why a tool would slow her down over it.

The gap-surfacer skill in the regulatory-legal plugin of Anthropic's claude-for-legal repository gives the reason in the message it has Claude show to non-lawyers. Certifying compliance, or closing a gap (a tracked shortfall between a policy and a regulation) as resolved, has legal consequences. The skill names two. First, "The certification can be used against the company if it's later shown to be wrong." Second, "premature closure leaves exposure unaddressed."

For the founder, this means that an incorrect certification can be turned against the company later, and an item closed too early leaves the problem in place. The skill therefore has Claude ask whether she has reviewed the matter with an attorney before going further.